**Question: Our monitoring dashboard shows a 0% error rate for the Claude API, yet users report blank or cut-off replies. Shouldn't a declined request come back as a 4xx?**

It doesn't. When a safety classifier (a check on requests and responses) declines a request, the Claude API returns a refusal with HTTP status 200. Anything keyed to failed status codes misses it, including your error handlers, your automatic retries, and your error-rate chart.

Both symptoms fit a refusal. It can end the response before any output, which gives a blank reply, or partway through, which gives a cut-off one. To confirm, inspect the body for `stop_reason` set to `"refusal"`. Count refusals as a separate metric, since error rates don't include them.